The gap-tracker.yaml schema used by the gap-surfacer skill in Anthropic's claude-for-legal regulatory-legal plugin defines what three of its fields may hold. `status` has four allowed values, `gap_type` has six, and `due` holds a date whose meaning depends on the item:

```yaml
gap_type: "partial"  # none | partial | full | new-policy | watch | comment-decision
due: 2026-06-01  # reg effective date, internal deadline, or comment deadline
status: "open"  # open | in-progress | closed | risk-accepted
```